Device Flow and Chatbot are two of the four Zoom OAuth 2.0 flows in the decision matrix of the Zoom plugin, a partner-built Claude plugin in anthropics/knowledge-work-plugins. Device Flow is for a device without a browser, such as a TV, a kiosk or IoT hardware, and its grant type is `urn:ietf:params:oauth:grant-type:device_code`. The Chatbot flow uses the grant type `client_credentials`, and the matrix lists it for a Team Chat bot only.